Narrowing the full set of Claude models down to a shortlist takes a single expression in Python, with no paging loop. Pagination happens automatically while the result of the Claude Models API list call is iterated, so the comprehension runs over `client.models.list()` itself and leaves `.data` alone.

```python
shortlist = [m.id for m in client.models.list()
             if m.capabilities and m.capabilities.context_management.supported]
```

TypeScript users of the Anthropic SDK find identical method names and the same auto-pagination on iteration.